"Right, but property managers with more than about 15 buildings go to the big regional firms. Cap it." An owner gives this correction on customer size after seeing a draft profile in an illustrative HVAC contractor example. Such a fix appears only once the owner is shown the profile, and it is rated above the whole enrichment step in value. Both claims come from the Ideal Customer Profile guide of the lead-finder skill in Anthropic's Small Business plugin.